`hook_failed`, as a `CLAUDE_RUNNER_SPAWN_REASON` value in a Claude Code self-hosted environment, is diagnosed from the orchestrator log. Locate the session's last `[runner:orchestrator] nack session=` or `stop: handing back session=` line before the request. The spawn error that the orchestrator sent comes after the `reason=` value and can continue onto the next lines. A `handing back session=` line shows that the orchestrator was stopping and never ran the `spawn-runner` hook, so nothing in the hook needs fixing. The variable requires v2.1.318 or later on the orchestrator; self-hosted environments are in public beta on Team and Enterprise plans.